**Structured outputs, citations, thinking and prompt caching on Google-managed Claude**

Structured outputs, citations, thinking and prompt caching are all supported on Claude Models on Google Cloud (Google managed), together with the Messages API and tool use. Two more features carry a condition. Resumable Messages is in beta, and fast mode applies to supported models only. These names are a selection and not the complete set. For any other feature, open that feature's own documentation page, which shows whether Claude Models on Google Cloud (Google managed) supports it.